An on-call engineer at a media company gets a late message asking what Claude Tag is set to in the newsroom's Slack workspace. She has only a terminal open and no wish to write a program.

A single curl command against Get Slack Workspace, a beta endpoint of the Claude API, returns the workspace and its settings. She sets `ID` to the workspace identifier, which starts with `slws_`, and `ANTHROPIC_API_KEY` to her key, then runs:

```bash
curl https://api.anthropic.com/v1/organizations/claude_tag/slack_workspaces/$ID \
    -H 'anthropic-version: 2026-10-21' \
    -H 'anthropic-beta: experimental-claude-tag-2026-10-21' \
    -H "Authorization: Bearer $ANTHROPIC_API_KEY"
```

The double quotes on the last header let the shell expand the key variable. Since the command omits `include_inherited`, the `settings` in the JSON reply hold what the workspace itself stores.